**During a migration I'd like to keep the old Anthropic webhook endpoint around, switched off, next to its replacement at the same address. Any catches?**

The main catch is the quota. An organization can have up to 32 organization webhook endpoints (beta, Claude API), and an endpoint whose `state` is `disabled` still counts toward that total. Your old and new endpoints take two slots even though only one is on.

As for the address, the rule is written for enabled endpoints: two enabled organization webhook endpoints in your organization can't have the same `url`. Plan the switch, and any rollback, so that the two are never both `enabled` at that URL. Anthropic skips events for a disabled endpoint and doesn't send them later.